**Q: My script reads `installLocation` from `claude plugin marketplace list --json`, and one entry doesn't have it. Is Claude Code's output broken?**

Check whether that entry is a marketplace hosted on claude.ai, because the missing field is expected there. `installLocation` normally records where Claude Code cached a marketplace, but an added claude.ai marketplace has no local clone. Its entry carries two claude.ai identifiers in that field's place: `marketplaceId` and `organizationUuid`.

Such an entry also includes `status`. It includes `scope` only when one is recorded, so treat `scope` as optional. Update the script to handle entries without `installLocation`.